**Q: EFS S3 setup file: what can I customize?**

One value. In the Amazon S3 setup file for Enterprise Frontier Safeguards (EFS) customer-owned storage, a beta feature that keeps data in a bucket in your own cloud account, you can set `ReviewExpiryDays` in CloudFormation or `review_expiry_days` in Terraform. It is the number of days after which Safety Case files and your team's responses expire. The maximum is 9,999. If you leave it alone, you get the default of 2,555 days, which is about 7 years. Think before changing it on a bucket in use, because a new number also covers files that are already stored there.